**Q: I'm the admin, and I want everyone in our company to get the same MCP server in Claude Code. I assumed `claude mcp add --scope managed` would push it out, but it errors. What am I missing?**

The managed scope can't be written from the command line. Both `claude mcp add` and `claude mcp add-json` fail with `--scope managed`:

```text
Cannot add MCP server to scope: managed
```

That scope holds the servers an organization supplies through the `managedMcpServers` managed setting, and Claude Code reads those from managed settings only. To give the server to every user, add it to `managedMcpServers` in the managed settings you deploy. The scopes the commands can write are `local`, `user`, and `project`.